Which Anthropic surface suits a team that writes its own agent loop around Claude? The answer is the same one that handles a lone request, a chat whose replies stream in, or a batch job. Tool use, structured outputs, and prompt caching belong to it as well. This is Anthropic's primary surface, the Messages API, as distinct from the server-managed agents of Claude Managed Agents (beta).